A technical writer typed "check this draft against our sources" and was left guessing how the work would be divided. She wants to decide who does what, in what order, and what comes back.

With Claude Code dynamic workflows, where Claude writes a script that orchestrates subagents, the prompt describes the harness you want. Much of it covers the shape of the work: stages, one agent per item, parallelism, structured output and the return value. The Claude Cookbook example's prompt, abridged:

```text
Use a workflow to fact-check the draft investor update at investor_update.md against
the source documents in sources/.
Structure the workflow exactly like this:
1. EXTRACT: one agent reads investor_update.md ...
2. VERIFY: one agent per claim, running in parallel. ...
3. SKEPTIC: for every "confirmed" verdict, one skeptic agent ...
4. REPORT: one final agent compiles a markdown fact-check report ...
```

She can follow that form with her own files.